**Telemetry and plugin MCP keys that apply before the restart**

`disableEssentialTelemetry` or `disableNonessentialTelemetry` set to `true` by a bootstrap server (the organization's per-user configuration endpoint) starts to apply before the restart in Claude Desktop 20.24353.0 or later. The same is true of setting `allowedPluginMcpServers` for the first time, removing entries from that list without adding any, or adding entries to `deniedPluginMcpServers`, unless a new `managedMcpServers` entry is waiting for that restart. The app still asks for the restart, because running work can keep its access to servers until then.